The Drafts MCP server, a Model Context Protocol server that connects AI assistants to the Drafts app on macOS, has three tools for workspaces and three for tags. Its workspace tools are:

```
drafts_list_workspaces
drafts_get_current_workspace
drafts_get_workspace_drafts
```

Its tag tools are:

```
drafts_list_tags
drafts_get_tag
drafts_add_tags
```

All six appear in the tool list on the Drafts plugin page of the Claude marketplace.